Agent-to-agent communication emerged at Anthropic when its incident response agent, on Claude Opus 4.5, asked an internal code-writing agent over Slack for a fix. Jason Clinton's CISO's guide to agentic AI says this expanded the blast radius, but the worst that could happen was the upload of a code change containing a production log line. The practice is now a regular part of Anthropic's incident root cause and remediation work, all with human-on-the-loop monitoring. Clinton, Anthropic's Deputy CISO, adds that outside incident response, agents communicating within chat channels with humans on the loop is the norm.